"Our bot only summarizes CI failures, so nobody can talk to it but our engineers," says a developer at a payments startup. The bot runs on the Claude API and has one tool, which returns build logs. Those logs include test output and package messages written by outsiders.

The assumption is unsafe, because prompt injection can happen with any tool. Tool output can carry text from sources outside the developer's control, such as a ticket, an email, a build log or a fetched page. An attacker who can influence that text might embed instructions that try to redirect Claude. This is called indirect prompt injection: the attacker never messages Claude directly and instead plants words where a tool will pick them up. The startup should treat the log tool's output as untrusted and enforce any risky step, such as a deploy, in its own code.